Every morning a freelance translator checks the same project tracker before doing anything else. She has connected it to Claude, and she would like to simply look at it, without first typing a message to make it appear.

Anthropic's changelog describes an update to Claude's interactive connectors, which display connected tools inside Claude, that covers this. A user can open a connected tool directly, with no prompt to write. The tools used most often can also be pinned in two places, the sidebar and the + menu. The translator can pin her tracker and start her day by opening it from either spot.

The update was rolling out as part of the new Claude that brings chat and Cowork together, so she sees these options once her account has the new Claude.